An explicit `cache_control` breakpoint on block 5 fixes caching for a Claude prompt with five static blocks and a sixth that changes each request: every later request reads the cached prefix. Automatic caching, the top-level `cache_control` field, is no fix, as it selects the last cacheable block, here the changing one. In this Python example the placeholders represent long text; Claude Opus 5.6 caches prompts of 512 tokens or more.

```python
client = anthropic.Anthropic()

response = client.messages.create(
    model="claude-opus-5-6",
    max_tokens=1024,
    system=[
        {"type": "text", "text": "<static block 1>"},
        {"type": "text", "text": "<static block 2>"},
        {"type": "text", "text": "<static block 3>"},
        {"type": "text", "text": "<static block 4>"},
        {
            "type": "text",
            "text": "<static block 5>",
            "cache_control": {"type": "ephemeral"},
        },
    ],
    messages=[{"role": "user", "content": "<timestamp> <user message>"}],
)
```